**Checking remaining requests after each call**

*My C# batch job calls Claude in a loop, and I'd love to print how many requests I've got left as it goes. Does the response tell me, and where would I look?*

Look in the HTTP response headers. The Claude API names its rate limit headers with the pattern `anthropic-ratelimit-*`, and `anthropic-ratelimit-requests-remaining` is the one you're after. In the Anthropic C# SDK, make the call through `WithRawResponse`, which returns the HTTP response, and then use `TryGetHeaderValues`:

```csharp
using var response = await client.WithRawResponse.Messages.Create(new MessageCreateParams
{
    Model = "claude-opus-5-6",
    MaxTokens = 1024,
    Messages = [new UserMessageParam { Content = "Hello" }],
});

if (response.TryGetHeaderValues("anthropic-ratelimit-requests-remaining", out var values))
{
    Console.WriteLine(string.Join(", ", values));
}
```

Call `await response.Deserialize()` when you need the `Message`.